**"Until plateau" and its two alternatives**

"Until plateau" is the option that `/claude-api hillclimb` recommends for running its improvement loop on a Claude app's eval: rounds continue until gains level off or a guardrail metric regresses outside noise. "One round at a time" proposes a change, runs it, reports and asks again, which suits a developer steering each edit. With "N rounds", the user types N, receives a report after that many rounds and is asked whether to continue. The selection serves as stopping condition and check-in cadence at once, and the loop works autonomously between check-ins.